# Design note: keeping the history of a Claude async tool loop consistent

An application that uses async tools on the Claude Messages API writes its own loop, because the SDK's tool runner doesn't support them. The feature also requires a model that supports async tools. Anthropic's Python example makes three choices about what enters `messages`, and they matter when you save the conversation and send it again later.

## A response enters only with its answers

The loop sometimes holds a `wait` call, which means it delays the answer until a background call finishes or a time limit passes. An error can occur during that delay. The loop therefore stores a response only after each of its tool calls has a result, so a failed hold leaves no unanswered call behind.

## Every call gets a result, including an unrecognized one

A call whose name matches none of the loop's tools is still answered. This is the fallback branch of the `match call.name` statement, where `first_results` collects the answers to the current response:

```python
case _:
    first_results.append(
        {
            "type": "tool_result",
            "tool_use_id": call.id,
            "content": f"Unknown tool: {call.name}",
            "status": "failed",
        }
    )
```

## The last message determines where results go

| End of `messages` | Destination of new results |
| --- | --- |
| A response from Claude after the last results | A new `user` message |
| The last results, with no response after them | That same `user` message |

In the second row, the newer result of a call takes the place of the older one. Suppose the last message holds a `"status": "running"` result for a test run and the next request fails. Cleanup stops the work and ends the call with a `failed` result, which replaces the running result in that message.